**Q: When Claude Code fetches a web page, does Claude read the raw content? I'm worried about pages with hidden instructions.**

Usually it doesn't. For most fetches made with Claude Code's WebFetch tool, a separate model call reads the page, and Claude receives that call's answer instead of the raw page. This is one of Claude Code's safeguards against prompt injection, the technique where an attacker plants malicious text to override or manipulate an AI assistant's instructions. It covers most fetches, not all of them, and no system is completely immune to attacks. When you work with external web services, Anthropic also recommends using virtual machines to run scripts and make tool calls.